Denial is how a client ends a custom tool call that still waits for confirmation in a Claude Managed Agents session with async tools (beta, header `managed-agents-2026-04-01`). In that state, the client doesn't send a `user.custom_tool_result` event with `is_error` set to `true`. The error result is for calls past that point, where the client stops the work in its own code and then reports that it did so.